If a sandboxed Claude Code command on macOS can't open a listening port or reach a localhost server directly, that is the default behavior. Linux and WSL2 work differently: every sandboxed command gets a loopback interface of its own, so the macOS switch changes nothing there. That switch is `sandbox.network.allowLocalBinding`, and the macOS restrictions hold as long as it remains `false`.